What should Claude be equipped with, where should it run, which task is it performing, and how does the application talk to it? Each question has a matching concept: an agent, an environment, a session and events. A developer creates the agent, then the environment, and starts a session. After that the application sends events, streams the responses, and steers or interrupts as needed. These four concepts and five steps structure the Claude Managed Agents beta.